To estimate her bill, the developer of a travel itinerary planner keeps a spreadsheet of daily request counts and multiplies them by a guessed price. The totals never match how fast her Claude Ultra plan's monthly API credits shrink.

Claude Console has a Cost page for tracking Claude API spend, at `platform.claude.com/spending/cost`. She can follow her spending there and check Claude API pricing in place of her guess. Cost depends mainly on the model chosen and how often the application runs, so those are the first things to review if spend is high.

A neighboring page answers a different question. The Billing page (`platform.claude.com/spending/billing`) lists her included credits under **Promotional credits**, with the amount and expiry date.